A backend developer setting up a fresh Ubuntu machine can either download an installer file for Claude Desktop or add a package repository. He wants Claude to run commands locally and would rather not chase dependencies.

The repository is the better route. For local commands, Claude Cowork (paid plans: Pro, Max, Ultra, Team, Enterprise) on Linux (beta) needs QEMU and supporting packages for virtualization. Installing with `apt install` from Anthropic's apt repository pulls them in automatically. Anyone who installs the .deb file directly must add them separately.

```
sudo curl -fsSLo /usr/share/keyrings/claude-desktop-archive-keyring.asc https://downloads.claude.ai/claude-desktop/key.asc
echo "deb [signed-by=/usr/share/keyrings/claude-desktop-archive-keyring.asc] https://downloads.claude.ai/claude-desktop/apt/stable stable main" | sudo tee /etc/apt/sources.list.d/claude-desktop.list
sudo apt update && sudo apt install claude-desktop
```

This method also delivers Claude Desktop updates through regular system package updates, which the downloaded .deb does not. He still needs hardware virtualization (KVM) enabled and his user in the KVM group.